The Opus rate is what you are billed for Claude Code on Amazon Bedrock when you don't pin a primary model. Opus models cost more per token than Sonnet models, and the default primary model with no pinning variables set is Opus 5.6. One way to make Sonnet the primary model is to set `ANTHROPIC_MODEL` to a full Sonnet model ID.